A recruiting team keeps a pinned document of house rules, and each recruiter pastes parts of it into every request to Claude in Slack. A new hire asks whether Claude will need to learn her preferences from scratch.

Claude Tag, Claude working in a team's Slack channels, has memory that follows places the same way access does. It accumulates for the team instead of for any individual. Each channel, public or private, has its own notes, and Claude reads those notes while working in that channel.

What Claude has saved about how `#recruiting` works is therefore there when the new hire asks in `#recruiting`, just as it is for her colleagues. A different channel has its own notes, so a rule saved only to `#recruiting`'s notes belongs to that channel.